Once "Allow members to export their own data" is turned on for a Claude organization, users run their exports from Settings > Privacy in Claude on the web or Claude Desktop. Claude for iOS and Claude for Android do not offer exports. Each export covers the user's own chats and links to the artifacts that user owns. The contents of uploaded files are not included.